To save a network hop, a developer of a warehouse inventory agent wrote a small helper that runs inside the agent's environment and posts follow-up instructions to the session. The helper authenticates with the credential it finds there, and its requests come back as 403 or 400.

Claude Managed Agents (beta, header `managed-agents-2026-04-01`) refuses this pattern in sessions with async tools. A `user.message` event is rejected when the request uses a credential that Anthropic issued to the agent's environment, or a credential limited to one session. The status can be 403 or 400, so error handling should expect both.

The message has to come from the developer's application instead. For the warehouse product, the code that sends `user.message` moves out of the agent's environment and into the inventory backend.